**We're on Claude Platform on AWS and want to batch with Claude Sonnet 5.6. Do we need to switch platform or model first?**

Neither. The Message Batches API, which processes groups of Messages API requests asynchronously, is stable on Claude Platform on AWS. It has the same stable status on the Claude API and on Claude Models on Google Cloud (Anthropic managed). On the model side, all active Claude models support it. That includes `claude-sonnet-5-6`, along with others such as `claude-fable-5-2`, `claude-opus-5-6`, `claude-haiku-5-5`, `claude-opus-4-8` and `claude-haiku-4-5-20251001`. Note the qualifier on Google Cloud: the stable listing is for the Anthropic managed offering specifically.